The BAA acceptance record is an email that Anthropic sends after a Claude Platform on AWS organization accepts Anthropic's Business Associate Agreement (BAA) in the Claude Console. It goes to the address entered during account setup. One additional address in the same domain can be entered before accepting, unless the setup address uses a public email provider, in which case no second address is allowed. Where any workspace has a customer-managed encryption key, the email might not be sent, and the BAA should be downloaded from the **HIPAA compliance** card after acceptance.